**The missing $50 under `CC-4410`**

Finance expects $250 USD for cost code `CC-4410` but sees $200 USD. The $200 comes from a claude.ai project tagged `cost_code` = `CC-4410`, and the other $50 comes from a chat outside that project with the identical tag. A report by project tag counts the project only and puts the chat's cost under no value. Switching to a Usage and Cost Analytics API report with chat and session tags, in beta for eligible Claude Enterprise organizations, produces the full $250 USD.